`betas` is an optional argument, of type List of String, on the `anthropic_beta_claude_tag_bundles` data source of the Anthropic Terraform provider (public beta). It holds extra values to send in the `anthropic-beta` header. Those values are additions and do not replace anything: the data source always sends `experimental-claude-tag-2026-10-21` in that header, and the values in the provider's own `betas` setting are sent as well.